**Slack's productivity-boosting AI tools**

Productivity-Boosting Tools is the heading that Anthropic's Slack case study gives to a group of Slack AI capabilities enhanced by Claude models. Here Slack's AI acts as an intelligent assistant. It helps users build workflows, and it helps them create detailed meeting notes from Slack huddles. The case study says these tools provide real-time advantages within the Slack platform.